A finance analyst taking over quoting reviews wants to tell at a glance which cost figures are real, which are guesses and which are missing. In the Claude for Manufacturing plugin, every commercial rate in the `## Plant rates` file carries exactly one of four states.

- **Set in environment:** the line holds the variable name only, and the value is read from the environment at run time.
- **Confirmed:** the value, who gave it and the date, written only after an explicit yes on the approval draft.
- **Placeholder:** the value and its assumption, marked "not confirmed".
- **Not set:** nothing to price on, and the gaps list names it.

```markdown
- **Burden rate:** set in environment (MFG_BURDEN_RATE)
- **Downtime cost per hour:** not set - see gaps
```

Here the analyst would learn that burden comes from a variable and that downtime cost has nothing to price on.